**Health Data Avatar (HDA): An Overview**

Health Data Avatar, abbreviated HDA, is a plugin listed in the Claude marketplace under the tagline "Your complete health history structured for Claude." Its stated purpose is to connect Claude to a user's complete longitudinal health history, meaning a record that follows one person's health over time.

The marketplace listing describes three actions that HDA helps a user perform securely on medical data: collecting it, structuring it, and searching it. These actions apply across seven kinds of material, which are lab results, handwritten letters, prescriptions, PDFs, scans, clinical notes, and health journals. Two further sources, wearables and apps, are described in the listing as arriving "soon," so they are presented as planned rather than as already supported.

Much of the plugin's described work concerns turning scattered documents into something a model can use. According to the listing, HDA parses files written in multiple languages and then summarises them in whichever language the user prefers. It also builds timelines. The listing sums up the result by saying that HDA "turns fragmented records into AI-readable context."

The tagline's two ideas map onto these claims. The word "complete" corresponds to the range of materials that HDA covers, from handwritten letters to lab results. The phrase "structured for Claude" corresponds to the parsing, summarising, and timeline building that the listing says convert those materials into context an AI can read.